**How is the number for `ExpiresInSeconds` supposed to be written in the Claude Go SDK? Bare integer, `time.Duration`, something else?**

Pass a count of seconds through `anthropic.Int`. This Files API upload gives a PDF 86,400 seconds (one day) from the moment of upload, where `report` is the file opened with `os.Open("report.pdf")`:

```go
temporary, err := client.Files.Upload(ctx, anthropic.FileUploadParams{
    File:             anthropic.File(report, "report.pdf", "application/pdf"),
    ExpiresInSeconds: anthropic.Int(86400),
})
if err != nil {
    log.Fatal(err)
}
fmt.Println(temporary.ID, temporary.ExpiresAt)
```

The last line prints the file's ID and its expiry time. Values must be whole numbers from 3,600 to 7,776,000 and can't be changed after the upload. Use `client.Files` with no beta header (SDK 1.65.0 or later), and don't count on expiry as guaranteed deletion.